**Draft step versus refine step in the math-proof `siege` skill**

The `siege` skill of the math-proof Claude Code plugin gives its judge sub-agent a different brief for creating `DIR/proof.md` (DIR being the run directory) than for improving it.

| | DRAFT BRIEF | REFINE BRIEF |
|---|---|---|
| Step name | proof draft | refine_2, refine_3, … in order |
| Job | Write the proof document once the rounds have concluded | Make proof.md strictly better by re-deriving the weakest steps and hunting for errors as a hostile referee would |
| Use of python3 | Whenever a concrete computation would confirm or kill a step, for instance checking a candidate identity on examples, verifying a constant or testing a claimed counterexample numerically | To check every concrete computational claim the judge relies on |
| Handling of proof.md | Written in this step regardless of whether extra queries are issued | Rewritten in full, after the incoming draft is saved as `DIR/judge/{S}_previous_proof.md`, where {S} is the step name |
| Close | Rewrite `DIR/notes.md`; reply in under 150 words | Rewrite `DIR/notes.md`; reply in under 150 words |

Extra queries are targeted deep-reasoning questions that the judge hands to worker engines. The draft brief promises that any such queries will be answered and that the judge will be invoked once more. It also sums up its attitude to computation with the phrase "Checking beats believing."

On honesty the two briefs agree almost word for word. Each tells the judge to be candid about what has not been proved, because "a clearly-marked gap is worth more than a papered-over one."